**How can I get my Claude Agent SDK agent to answer from the summary numbers in CLAUDE.md rather than digging through the data files?**

Tell it so in the prompt. CLAUDE.md, the agent's persistent context file, guides the agent without restricting which data sources it reads, and the agent may prefer detailed CSVs when they exist. The Claude Cookbook tutorial "The chief of staff agent" (September 12, 2025), which uses Opus 5.5 (`claude-opus-5-5`), therefore recommends explicit prompt instructions.

Its example phrasing is "high-level financial numbers from context". Those words signal that you want the simplified executive summary held in CLAUDE.md, which in the tutorial's startup scenario is roughly $500K burn and 20 months of runway, rather than the precise month-by-month data in `financial_data/burn_rate.csv`.